Cloud sessions are the Claude Code feature that runs a task in a fresh cloud sandbox cloned from GitHub. The work takes place in that new sandbox rather than in a local session on your machine. This makes cloud sessions a good fit for delegating self-contained, asynchronous work: you hand off the task, leave it running, and check on it later.